**Do personal skills get scanned, or only the shared ones?**

*New admin here. If someone uploads a skill just for themselves, like one that formats our team's weekly report, does Claude Enterprise check it? What about skills they save with Claude?*

Both are in scope for skill and plugin security scanning on the Enterprise plan. Claude scans each new version of whatever members upload or edit for their own use, so the weekly report skill is checked on upload and again after an edit. Skills that members save with Claude are scanned at every save, for the members whose uploads are scanned.

That last condition matters if your organization uses custom roles, because you can then choose whose uploads are scanned through each role's **Skill and plugin security scanning** capability.